**Environment key: display, lifetime and storage**

An environment key is the credential that `cma-server-admin bootstrap` issues for workers you run against a self-hosted Claude Managed Agents server. It looks like `sk-ant-oat01-...` and appears in the output as `ANTHROPIC_ENVIRONMENT_KEY`, along with a key ID and an expiry:

```text
export ANTHROPIC_ENVIRONMENT_KEY='sk-ant-oat01-...'
# key id: 'etok_...'  expires: '...'
```

The command displays the key a single time. Copy the key, the `etok_...` ID and the expiry into your secret manager. The key is valid for 365 days and then stops working, so replace it ahead of that date.